The choice of what happens after an AI use case triage is left to the lawyer, who picks from a set of options Claude lays out at the end. Five branches serve as defaults (draft the X, escalate, get more facts, watch and wait, something else), but they are only a starting point, and Claude is told to tailor them to the result just produced. This closing device is the next-steps decision tree from the `## Outputs` section of CLAUDE.md, required by the use-case-triage skill of the ai-governance-legal plugin in Anthropic's claude-for-legal repository.